An impatient principal investigator asks why the real samples cannot go in as soon as the software is installed. The nextflow-development skill in Anthropic's Bio-Research plugin, from the knowledge-work-plugins repository, puts a trial run first. Step 3 runs the nf-core test profile, which validates the environment with small data and must pass before real data is used. The general form is:

```bash
nextflow run nf-core/<pipeline> -r <version> -profile test,docker --outdir test_output
```

The `-r` flag pins the pipeline version. For the lab's RNA-seq project, the command becomes:

```bash
nextflow run nf-core/rnaseq -r 3.22.2 -profile test,docker --outdir test_rnaseq
```

The other two pipelines follow the same pattern: `sarek` uses `-r 3.7.1` with `--outdir test_sarek`, and `atacseq` uses `-r 2.1.2` with `--outdir test_atacseq`. The samplesheet for the lab's own samples comes next, in Step 4.